A procurement lead is waiting for a summary of an auto-renewing supplier contract, and nobody has logged the renewal date yet. The stakeholder-summary skill in the commercial-legal plugin of Anthropic's claude-for-legal repository covers this case. When no `renewal-tracker` output exists for the contract (`renewal-tracker` is the plugin's renewal-tracking skill), Claude is told to take one of two paths. It can run `renewal-tracker` for the contract first and then write the summary. Or it can write the summary without asserting any tracker entry and include this action item:

```markdown
- [ ] Add to renewal tracker — not yet done.
```

The skill's reason is that claiming an entry exists when it doesn't is worse than leaving out the reassurance. The procurement lead would then rely on a reminder that will never fire.